**One request, two models, one set of top-level counts**

Two models can work on the same Claude API request while the headline token counts describe just one of them. This happens with server-side fallback (beta), where a refusal is retried on a different model. The top-level `usage` figures are those of whichever attempt produced the message that came back, and no cross-model sum is ever placed there. Anyone who wants to know what every attempt consumed should open `usage.iterations`, which keeps a record for each one.